Building a DCF valuation model calls for spreadsheet work and for your own analysis method, and a single Claude Messages API request can draw on both. Anthropic's Excel Agent Skill (`xlsx`) covers the first, and a custom DCF Skill you created covers the second. With the `code_execution_20250825` tool enabled, both are listed under `skills` in the `container` parameter, as in this Python call:

```python
client = anthropic.Anthropic()
dcf_skill_id = "skill_01AbCdEfGhIjKlMnOpQrStUv"  # from the create response

response = client.messages.create(
    model="claude-opus-5-6",
    max_tokens=4096,
    messages=[{"role": "user", "content": "Build a DCF valuation model for a SaaS company"}],
    tools=[{"type": "code_execution_20250825", "name": "code_execution"}],
    container={"skills": [
        {"type": "anthropic", "skill_id": "xlsx", "version": "latest"},
        {"type": "custom", "skill_id": dcf_skill_id, "version": "latest"},
    ]},
)
```